A spreadsheet with one column, "question", is the draft test set for a Claude feature that explains school science worksheets. In production, though, each request also carries the worksheet as a PDF and a summary of the student's earlier sessions.

In an eval (inputs, a runner and a grader), each case must carry everything the app's entry point consumes. No fixed schema is imposed. Often an input is just a prompt string, but it can also include:

- attached files or images, such as a PDF
- user metadata or a profile
- summarized memory of prior conversations
- a conversation prefix
- a path to a docker image or a workspace for an agentic environment

The developer asks what one real request holds besides the text, then gives every case its worksheet PDF and its session summary alongside the question.